**Q: `SummaryIndexedVectorDB` takes an `api_key`. I pass my Anthropic key there, correct?**

No, that argument is for your Voyage AI key. In the Claude Cookbook retrieval augmented generation guide (July 2, 2024), the Python class `SummaryIndexedVectorDB(name, api_key=None)` uses the key to create its embedding client from the `voyageai` library. When you pass nothing, it reads the `VOYAGE_API_KEY` environment variable:

```python
class SummaryIndexedVectorDB:
    def __init__(self, name, api_key=None):
        if api_key is None:
            api_key = os.getenv("VOYAGE_API_KEY")
        self.client = voyageai.Client(api_key=api_key)
```

Either set `VOYAGE_API_KEY` and supply only `name`, or pass the Voyage key explicitly. The guide as a whole needs two API keys: one from Anthropic to interact with Claude and one from Voyage AI to generate embeddings.